**Q: What's the right way to start the web MCP Inspector for automated review of an MCP App's widget? And is the sandbox port setting worth bothering with?**

Launch it once, loopback-only and in the background, with a session token that you generate yourself:

```bash
TOKEN="$(openssl rand -hex 24)"
HOST=127.0.0.1 CLIENT_PORT=6274 MCP_SANDBOX_PORT=6275 \
MCP_AUTO_OPEN_ENABLED=false MCP_INSPECTOR_API_TOKEN="$TOKEN" \
mcp-inspector --web &
```

`HOST=127.0.0.1` keeps the MCP Inspector on loopback, and `MCP_INSPECTOR_API_TOKEN` pins the token to the value in `$TOKEN`. Do set the sandbox port. An MCP App is a tool that carries a UI widget, and that UI is served from a separate sandbox port. Pinning `MCP_SANDBOX_PORT` keeps the address explicit, so your automation knows where it is.